How long does a transcript last once an agent has done its work in Claude Managed Agents (beta)? It remains until the developer deletes it, and the session that it belongs to is a stateful resource. As for retention terms, self-hosted Managed Agents under Legacy ZDR is the only exception to a general rule: Managed Agents is not eligible for zero data retention, abbreviated ZDR.